Getting more than basic page retrieval from Claude on Microsoft Foundry depends on where the deployment is hosted. Cache bypass comes with `web_fetch_20260309`, for example, and Azure hosting stops at the basic `web_fetch_20250910`. The hosting option that covers all web fetch tool versions in the Messages API is Microsoft Foundry hosted on Anthropic. This Python `tools` list suits such a deployment but not an Azure-hosted one:

```python
tools = [
    {"type": "web_fetch_20260309", "name": "web_fetch"},
]
```